"Log the error and carry on" is how a theater's seating bot treats every problem in the desktop box-office program. One evening a click on the row field failed, the bot continued, and the seat number landed in a search box.

For the computer use toolset (`computer_toolset_20260801`) on the Messages API, here with `claude-opus-5-6`, carrying on is the wrong policy inside a batch action, which is several `tool_use` blocks returned in one response. Later steps usually rely on earlier ones: `type` sends its text to whatever the preceding `left_click` focused. Execute the blocks sequentially, following their order in `content`, and once one fails, leave the remaining actions unrun. The skipped blocks still need answers, so give each a `tool_result` with `is_error: true` and the text `Not executed: an earlier computer action in this turn failed.`